A developer of a home-renovation chat widget wants small badges, such as "paint calculator," to appear once Claude has picked tools from a large catalog. Her code watches the block where the lookup began, and no tool names ever show up there.

With Claude Platform's tool search tool and streaming on, results come in a separate content block. Its `content_block_start` event has type `tool_search_tool_result`, and its `tool_use_id` repeats the `srvtoolu_...` ID of the search call:

```sse
event: content_block_start
data: {"type": "content_block_start", "index": 2, "content_block": {"type": "tool_search_tool_result", "tool_use_id": "srvtoolu_xyz789", "content": {"type": "tool_search_tool_search_result", "tool_references": [{"type": "tool_reference", "tool_name": "get_weather"}]}}}
```

The block's `content` is a `tool_search_tool_search_result`. Inside it, the `tool_references` array holds `tool_reference` entries, each naming one discovered tool in `tool_name`. The widget loops over that array and draws one badge per name. After this event, Claude continues with the discovered tools.